**The `input_tokens` trigger and async results**

An `input_tokens` trigger is the default trigger for `clear_tool_uses_20250919`, the tool result clearing edit in Claude's context editing. Results of async tool calls are left in place by that edit, and they can hold the prompt above the trigger. From then on, every new ordinary tool result can cause an older one to be cleared, and each clearing invalidates the prompt cache. Setting `clear_at_least` addresses the pattern by making the edit clear in larger batches.